An attempt whose changes passed the tests was still scored as a failure in one of Anthropic's SWE-bench Pro runs, because a safety monitor in the evaluation environment halted it early. Without that attempt, the `high` effort result would be 96.5%. Eight other `high` attempts out of 463 failed by hitting the 16,384-token cap per turn, which never triggered at `low`. These single runs at `low` and `high` supply the figures for Claude Fable 5.2.